More headroom or no limit at all: those are the two choices for continuing a Claude Managed Agents session that has paused at its spending cap. Sending events accomplishes neither, since both are done by updating the session's budget. For headroom, set the budget to an amount greater than the list cost consumed so far. To drop the limit entirely, send the update below, which clears the `budget`.

```json
{ "budget": null }
```